Two buttons sit under unfinished answers in a C# grant-finding tool for nonprofits. "Resume" appears when `claude-opus-5-5` pauses its turn, and "Try again" appears when the connection fails mid-answer. The developer wrote separate code for each and copies the last question back in for the retry.

Both buttons can make the same call. The tool uses the SDK thread helper for message threads, the beta feature that stores a conversation on the server between turns. Calling `Send()` with no messages resumes a response that stopped with `pause_turn`. The same empty call resends a turn whose stream ended partway, which the helper never retries by itself. The method is also `Send()` in Go, `send_message()` in Ruby, and `send()` in the other SDKs.

One exception applies: after a dropped stream with a strict tool or a JSON output format, start a new thread that leaves out the response.